Suppose a task needs a Rust or Go module, a YAML settings file and a Markdown write-up. All of them can be handed to a Claude Managed Agents agent (beta) by mounting them in the session sandbox. The `.rs` and `.go` files count as source code, along with `.py`, `.js`, `.ts` and other languages. The `.yaml` file belongs with the data formats `.csv`, `.json` and `.xml`. The `.md` file is a document, as is `.txt`.